**Writing raw HTTP calls to mount a GitHub repo in Claude Managed Agents. Is there a GitHub-flavored beta header, and can I drop it on older models?**

The required beta header for GitHub access in Claude Managed Agents is `managed-agents-2026-04-01`. It is named after Managed Agents, with nothing about GitHub in the string, and it is the only one listed for the feature. Beta headers are how you reach experimental features before they join the standard API.

Your choice of model won't let you skip it. GitHub access has beta status on every model, so an agent on `claude-opus-4-6` is in the same position as one on `claude-opus-5-6`: the feature is beta for both, and both need `managed-agents-2026-04-01`.